If an AI tool takes over much of the hands-on building, what fills an engineer's day? A team lead planning next quarter's workload is stuck on that question. Boris Cherny, creator of Claude Code at Anthropic, gave his own answer in the Office Hours interview with Spotify's Niklas Gustavsson. He said he had seen a big shift away from implementation time, "because now Claude Code does it in the background while I do other stuff." Three activities had filled that time for him: thinking about what's next, talking to customers, and prototyping, of which he was doing much more than he expected. Some of the prototyping was for external products and some for internal automations. When Cherny asked how the change had worked for him, Gustavsson, Spotify's Chief Architect and VP of Engineering, said it had been similar.